Can the tokens in a Claude message be measured in advance with a feature that qualifies for zero data retention (ZDR)? Yes, with one qualification, which is that Covered Models are subject to restrictions. The ZDR-eligible feature in question is token counting, which the Claude API offers as `messages/count_tokens` and which returns the total input tokens of a request.